`/claude-security:hosted` is a command of the Claude Security plugin for Claude Code. If your organization uses the managed Claude Security product, the hosted scanning service on the Enterprise plan, the command shows that product's findings in your session:

```
/claude-security:hosted
```

Before you use it, read the requirements and the risks. The plugin describes both under "Findings from hosted Claude Security" in its folder of the `anthropics/claude-plugins-official` repository on GitHub.